**Pre-flight checklist: pulling production logs into a Claude app eval**

Run through these items before fetching a single record for an eval (a set of inputs, a runner that sends them through the app, and a grader) of an app that calls the Claude API.

1. **Locate the logs.** Find out whether transcripts sit in Datadog, a database, S3 or a logging endpoint, and whether a sample can be pulled. They are the highest-fidelity inputs and the first source to consider.
2. **Confirm the owner's comfort.** Availability alone is not enough; the app's owner has to be comfortable with the logs being used.
3. **Ask about retention.** Will a retention policy force deletion of this data?
4. **Ask about PII.** Does the data contain personally identifiable information that can't sit in a repo?

Items 3 and 4 are settled before the pull. If the answer to either one is yes, the raw records are not copied into the repo, and one of three workarounds applies:

| Workaround | What the repo holds | What else is required |
|---|---|---|
| Identifier-only storage | Identifiers of the inputs | The runner fetches the real inputs at eval time, so nothing sensitive lands on disk |
| Owner-anonymized sample | The anonymized sample | The data's owner pulls and anonymizes it themselves |
| Synthetic rewrites | Rewritten cases | Identifying content is replaced, shape and difficulty are preserved, and the owner sees the rewrites before they are used |

With two answers of no and a comfortable owner, the sample can be pulled and used directly.